The `handbook-updates` skill in Anthropic's employment-legal plugin ends its output with a five-item checklist headed "Ready to publish", covering what should be settled for a proposed employee handbook change. Two of the items are conditional.

```markdown
### Ready to publish

- [ ] Cross-references updated
- [ ] State supplements updated
- [ ] [If benefit reduction: notice/consideration addressed]
- [ ] Version number and date updated
- [ ] Acknowledgment process (if required)
```